**I export HTTPS_PROXY in ~/.bash_profile on my Linux host, so Claude Desktop's SSH sessions inherit it automatically, right?**

Don't count on it. A Claude Desktop SSH session can start without the proxy and CA (certificate authority) variables that you set in any of these files on the remote machine:

* `/etc/profile`
* `~/.profile`
* `~/.bash_profile`
* `~/.zprofile`
* `~/.zshrc`

If your Linux remote machine needs a proxy or CA certificate and the session reports `The connection from <host> to the API failed` or a certificate verification error, put those variables in `~/.claude/settings.json` on that machine. Leave the keys already in that file in place when you add them.